**Q: Saw `max_tokens: 0` in some Claude API code, fired during idle periods. Bug?**

Probably deliberate. A request with `max_tokens: 0` serves as a keep-alive for the prompt cache, holding a cached prefix warm through a pause. It is an alternative to the 1-hour cache duration, which writes at 2x base input where the default duration writes at 1.25x. For pauses well short of an hour, the keep-alive can come out cheaper than paying that higher write rate. How much cheaper depends on the model, because cache-read prices differ by model: the advantage is greatest where cache reads are cheapest. It can win, but it doesn't always, so compare both options against your real gaps between requests.